**Q: Our research agent checks claims against a long list of sources, one by one, and it takes ages. Is there a Claude Managed Agents feature built for that shape of job?**

Yes, dynamic workflows. They suit work that breaks into many pieces, and cross-checking many sources is a typical case, as is reviewing hundreds of documents. The agent writes a workflow, a program that runs many agents in phases and merges their results, and the server executes it in the background as a workflow run.

The speedup comes from parallelism. A run's agents can work at the same time, so a long task can finish sooner than it would with one agent taking each piece in sequence.

Managed Agents is in beta (`managed-agents-2026-04-01`), and dynamic workflows need the `multiagent_20261001` type, which Amazon Bedrock doesn't offer.